**Q: Quick way to catch a typo in my Claude plugin's files before uploading?**

If you have Claude Code installed, use its validate command. Run it from the parent of the plugin folder. For a plugin in a folder named `expense-reports`:

```bash
claude plugin validate ./expense-reports
```

When the manifest (`.claude-plugin/plugin.json`) and any component files parse, it prints:

```text
✔ Validation passed
```

When they don't parse, it names the field to fix. A pass tells you that the files parse. To see the plugin's parts load, test it on each surface your users will use. In Claude Code, `claude --plugin-dir ./expense-reports` starts a session with the plugin loaded from your working copy.